**Q: What does the triage-nda skill look for in the part of an NDA about giving information back?**

The `triage-nda` skill, part of Anthropic's legal plugin in the knowledge-work-plugins GitHub repository, tells Claude to check an NDA's return-and-destruction clause for four things. First, the obligation should be triggered on termination or upon request. Second, its scope should be to return or destroy confidential information and all copies. Third, it should contain a retention exception that allows a party to keep copies required by law, regulation, or internal compliance/backup policies. Fourth, any certification should be reasonable. On that last point the skill draws a line: a certification of destruction is reasonable, while a sworn affidavit is onerous.